**Users occasionally get two "your agent needs input" notifications from our Claude Managed Agents webhook handler. I figured each retry gets a fresh ID, so I was about to hash the payload. Is there a simpler key?**

Retries do not get a fresh ID. The envelope's top-level `id` belongs to the event, not to the delivery attempt, and every retry carries it unchanged. Deduplicate on that value and skip the hashing.

In a Python Flask handler, `event` is the result of the SDK's beta `client.beta.webhooks.unwrap()` call and `seen_event_ids` is your own collection of handled IDs:

```python
if event.id in seen_event_ids:
    return "", 204
seen_event_ids.add(event.id)
```

The early 204 acknowledges the repeat without notifying anyone twice. Avoid `data.session_id` as the key: it names the session, so separate events about one session would be mistaken for duplicates.